# Which browser toolset options should you set?

A driver for the beta browser toolset (`browser_toolset_20260801`) in the Anthropic TypeScript SDK takes its options at construction. Use these questions to decide which ones you need.

**Should some addresses be off limits?** Pass `urlPolicy`, a `(ctx, url) => void` function that checks the address of each `navigate` call. Throwing from it refuses the call. If you leave it out, `navigate` is not checked at all.

**Does the task upload files?** Pass `filePolicy`, which takes a `BetaFilePolicy` such as `BetaNodeFilePolicy`. An exception from it refuses the call. With no file policy, uploads are refused and download paths stay hidden.

**Do you need console output, network logs, scripts or uploads?** The members `read_console`, `read_network`, `javascript_exec` and `file_upload` are off until `configs` turns them on, using the form `{ <member>: { enabled: boolean } }`. The same option turns a member off. Enabling `javascript_exec` or `file_upload` also requires `confirm`, the approval callback.

**Does the `tools[]` entry need extra fields?** Put them in `toolConfigs`. When it is unset, none are sent.

In this example, `MyBrowser` is your subclass of `BetaAbstractBrowserToolset20260801`, `backend` reaches your browser, and `examplePolicy` is a URL policy you wrote:

```ts
const browser = new MyBrowser(backend, {
  urlPolicy: examplePolicy(['example.com', 'iana.org']),
  configs: { read_console: { enabled: true } },
  toolConfigs: { cache_control: { type: 'ephemeral' } },
});
```

**Will the settings differ between tasks?** To change any option, build a new toolset and a new tool runner. For instance, a second task that needs `read_network` gets its own `MyBrowser` instance and its own `toolRunner` call.